**How the `ant` CLI treats its identity token file**

The `ant` CLI gets its Workload Identity Federation identity token from disk, at the path in the `ANTHROPIC_IDENTITY_TOKEN_FILE` environment variable. It reads that file again at every token exchange with Anthropic, so whatever token the file contains at that moment is the one used. Okta places no token in the workload's runtime, which leaves the writing to you: in a long-running shell, request a new Okta token on a timer and save it to the same file.